**Q: Are blocked emails and files fully hidden from Claude's search?**

Not always. With sensitivity label blocking (in beta for Claude Enterprise plans), searches through the Microsoft 365 connector leave out files and emails with a blocked Microsoft Purview label when Microsoft's search index holds that label. Until the index has it, a search can return a blocked file's name. For a blocked email, it can return the subject, sender, recipients, and date.

Two mail folders have an extra exception: labeled email in Sent Items and Drafts might still appear when Claude searches the whole mailbox.